Claude's thinking feature, which lets the model reason before it answers, is eligible for zero data retention (ZDR), and restrictions apply to Covered Models. Its status is stable on seven platforms: the Claude API, Amazon Bedrock, Amazon Bedrock (bedrock-runtime), Claude Platform on AWS, Claude Models on Google Cloud (Anthropic managed), Claude Models on Google Cloud (Google managed), and Microsoft Foundry.